**I downgraded a colleague's role in Claude Enterprise. His Admin API keys lost their write scopes with it, correct?**

No, the keys are unchanged. Admin API keys belong to the organization, not to the person who created them, so each key he made stays active with its original scopes (the permissions on the key, such as `write:members`).

Stronger actions don't touch the keys either. Removing him from the organization or deprovisioning him through your identity provider ends his own access, but not the keys he created. Waiting won't help, since a key created in claude.ai does not expire. A key's secret works for anyone who has a copy, so cutting off that access means replacing the keys and deleting the old ones.